**Hook scripts go in `scripts/` when using `/plugin-dev:create-plugin`, right?**

They don't. Phase 5 of that command, from the plugin-dev plugin for Claude Code, says any hook scripts belong in `examples/`, not `scripts/`. Hooks are a plugin's event-driven automation, and their configuration goes in `hooks/hooks.json`. The command has Claude prefer prompt-based hooks when the logic is complex and use `${CLAUDE_PLUGIN_ROOT}` for portability. Two utilities handle testing afterward: validate-hook-schema.sh and test-hook.sh.